A wedding photographer has linked two travel apps to Claude, and either might help with an upcoming trip. She wonders whether Claude will quietly pick one and leave the other out.

Anthropic addressed this in its April 23, 2026 announcement about connectors, which give Claude access to a service on the user's behalf. When more than one connected app could help answer a question in the Claude apps, Claude shows them all and lets the user choose. On ordering, Anthropic wrote: "When two connectors could help, you see both, ranked by what's most useful to you." Anthropic also said that there are no paid placements in conversations with Claude. So when the photographer asks about her trip and both apps could help, she sees both and decides for herself which one to use.